# Decision Guide: Where a Slack Response Belongs

The slack-messaging skill, included in the partner-built Slack plugin in anthropics/knowledge-work-plugins, applies whenever Claude composes, drafts or helps a user write a Slack message, including through `slack_send_message`, `slack_send_message_draft` or `slack_create_canvas`. Part of its guidance concerns where a message should go. The questions below cover its rules.

**Is the response only a simple acknowledgment?** An emoji reaction is preferred over a reply message. There is a limit here: the tools of the Slack MCP server, which the plugin uses to reach the workspace, can't add reactions. Claude is told to suggest that the user add the reaction manually if appropriate.

**Does it answer a specific message?** Reply in that message's thread. The reason given is that threaded replies keep the main channel clean.

**Does that thread reply contain information everyone needs to see?** This is the only case for `reply_broadcast`, the option that also posts the reply to the channel. When the reply falls short of that condition, the option stays unused.

**Does it continue a conversation that already exists?** Find the original message and reply to it. Starting a new thread for an ongoing discussion is something the skill says not to do.

**Is it a new topic, an announcement, or a question for the whole group?** Post it directly in the channel, outside any thread. These three are the cases the skill assigns to a channel post.